Anthropic's webinar "Enterprise Transformation with Claude on AWS: Paths to Production" lays out four ways to run Claude on Amazon Web Services (AWS). The first is building on Claude Platform on AWS, which offers the full Anthropic API. The second is building on Claude on Amazon Bedrock, where AWS serves Claude. The third is rolling out Claude Enterprise in AWS Marketplace, and the fourth is deploying Claude Desktop on Amazon Bedrock, meaning the desktop app pointed at the company's own Bedrock.